**Glossary of terms from Jamf's Claude program**

These terms appear in Anthropic's case study of Jamf, a software company that manages and secures Apple devices and rolled out Claude Enterprise across its 16 departments.

**Express lane.** This is the first path in Jamf's "One Framework, Three Roads" governance model. It covers approved tools like Claude Enterprise and needs no special approval.

**Toll Road.** The second path handles configured use cases, such as custom Skills and MCP connectors. These need documentation and department-level review.

**Off-Road.** Fully custom API implementations take this third path, and they require architecture and security sign-off.

**AI Department Scorecard.** Jamf's AI program team built this interactive dashboard with Claude in roughly eight hours. All 16 department leaders reviewed it weekly.

**Automated new hire data.** This HR use case eliminated five years of manually copying and pasting from another software tool.

**Policy review Skill.** Run monthly by HR, it flags compliance deadlines across regions before they are missed.

**HR virtual agent.** Built by the HR team, the agent deflects Tier 0 inquiries before they hit the service desk.

**Democratization thesis.** The case study uses this phrase for a broader idea in Jamf's program and cites as a proof point the fact that non-technical employees created many of the HR use cases.